Nadia suspects that Google Workspace is giving Claude two different addresses for a nurse educator at her hospital group, but she wants proof before changing anything. Her organization is on an Enterprise plan with SCIM provisioning, meaning Google creates the Claude seats automatically.

Three checks in the Google Admin console confirm an SSO/SCIM email mismatch:

1. Under Apps → Web and mobile apps → [Claude app] → Auto-provisioning, she sees which attribute is mapped to the email field sent to Claude.
2. In the same app's SAML attribute mapping section, which governs single sign-on, she finds the attribute mapped to email and notes its source.
3. In Directory → Users → [User], she compares the educator's Primary email with any listed Alias emails.

Claude requires the two emails to match exactly. These checks also serve Console organizations that use SCIM.